An intern scrolls through a terminal full of lines reading "here" and cannot tell which function printed which. The console.log strategy in the Debugging Guide of the archived `anthropics/riv2025-long-horizon-coding-agent-demo` repository, written for the demo's coding agent, addresses this problem. It rates bare logs as bad because they carry no context, and it favors a bracketed component or function label followed by an object of relevant values:

```javascript
// GOOD: Descriptive with context
console.log('[VirtualFileSystem.writeFile] Starting:', {
  path: filePath,
  contentLength: content.length,
  mode: this.mode
});

// BAD: No context
console.log('here');
console.log(data);
```

The guide also names five places for logs: function entry points for inputs, before conditionals for decision data, after transformations for results, before returns for outputs, and in catch blocks for errors.